Smart apps are one layer of DXC Technology's Assure orchestration platform for insurance. Each is a purpose-built agent that handles a single job. Anthropic's case study on DXC gives two examples: first notice of loss, which comes when an accident is reported, and reserving, which means setting money aside for a claim. The single-job design lets clients start small, prove value and scale.